**An agent with no `skills` field can still have skills**

No upload step, no `skills` field and no version bookkeeping are required when skills travel with the code. In Claude Managed Agents (beta `managed-agents-2026-04-01`), an agent whose definition never mentions skills receives them once its session mounts a GitHub repository with a root `.claude/skills/` directory. The environment has to be Anthropic-hosted (`anthropic_cloud`) for the repository to be cloned and scanned. Because the mounted repository supplies them and the agent definition does not, these are repository skills.